Idle cleanup handles most sessions on Samuel's fintech platform, yet a few machines stay up indefinitely because their sessions never count as idle. He is considering a cron job that deletes anything older than a day.

Claude Code self-hosted environments, in public beta for Team and Enterprise plans, have a runner flag for this. `--kill-session-after-min` limits each session to a number of minutes and serves as a backstop for sessions that don't count as idle. With on-demand runners, Samuel's `spawn-runner` hook, which the orchestrator runs to start a runner for each queued session, should pass it to every runner it starts:

```bash
--kill-session-after-min 480
```

The limit applies to each session, so the value should sit above the longest session he expects. If his team's biggest migrations take six hours, 480 minutes leaves room.